# From measurement to delivery: the sequence of a sweep

In Anthropic's "Picking the Right Model" Code with Claude workshop, the eval-audit-and-sweep skill has Claude run an eval across cells (combinations of model, thinking and effort) and report which gives the best quality per dollar and per second. The later stages run in this order.

**First, measure.** The `sweep.md` reference offers an example wrapper, `run_cell(model, thinking, effort, examples, run_one, judge, price)`, to be adapted rather than copied. It clocks every example using `time.monotonic()`, totals input and output tokens, tallies the passes that the judge awards, and prices the cell as `in_tok / 1e6 * price[0] + out_tok / 1e6 * price[1]`.

**Second, plot.** Claude draws three identically laid-out PNGs. They set pass rate (%) against average output tokens per task, average agent cost per task, and average time to last token per task.

**Third, review.** Before the user is shown anything, Claude reads the images back with a newcomer's eye. Marks that no legend explains get fixed, and so does legend text that only restates the obvious.

**Fourth, package.** Alongside the PNGs, Claude writes a self-contained `sweep_report.html` holding the per-cell data table and all three plots. Each figure goes into an `io.BytesIO` buffer, through `base64.b64encode`, and into `<img src="data:image/png;base64,...">`. The skill's reason is that terminal image rendering is unreliable across harnesses and clients, whereas an HTML file opens in any browser and is easy to share.

**Last, recommend.** The sweep closes with one or two sentences, not a table. The skill's sample wording names a model with its effort and thinking settings, compares pass rate, cost per success and latency against a bigger model, and says when the bigger model would still be worth it.